No WSL (Windows Subsystem for Linux) and no Hyper-V are needed to sandbox analysis code on a Windows PC running the Claude Science desktop app. A launcher bundled with the app starts each analysis process under the member's account and confines it using isolation that Windows already provides. That built-in mechanism is called an AppContainer. The standalone app has since closed, with access ending December 16, 2026 for most members and January 8, 2027 for Enterprise.